The single-cell-rna-qc skill for Claude works with single-cell RNA-seq data in two file types: `.h5ad` files and `.h5` files. For data in these formats, the skill lets Claude perform quality control using scverse best practices, including MAD-based filtering and comprehensive visualizations. It can be used in Claude Code and in Claude.ai.